A sports analytics team is listing what its agent can take for granted. One line reads: "Any built-in tool we mark as schema-locked will never fire on malformed input." The agent runs on `claude-opus-5-6` and also crunches match statistics by running code.

The line is nearly right for strict tool use on Claude Platform, where `strict: true` makes tool inputs follow a JSON Schema. A strict call can still fail to match. For server tools, as opposed to the client tools an application supplies and runs itself, the rule is that a strict server tool runs only on a call that matches.

Code execution is the exception, so the team cannot extend the assumption to the tool it uses for statistics. A corrected line would say: "Strict server tools run only on matching calls, except code execution."